**Q: A for-loop over my test cases is maybe thirty lines. Convince me that `runner-scaffold.mjs` in the Claude API skill is worth starting from.**

The payoff comes with your second variant. The scaffold is already hillclimb-shaped, meaning it fits the `/claude-api hillclimb` loop that adds variants beside `baseline`, so adding `v2` later is one flag instead of a refactor. It ships with:

- rep-aware filenames plus resume
- frozen-pairwise-reference handling
- read-only `_state.json`
- jittered backoff
- a per-case wall-clock ceiling
- a served-model assertion
- a harness-integrity gate
- a failure sidecar

Your own work is limited to filling in `loadCases`, `runCase` and `gradeCase`. The recommendation to start from the scaffold is for projects with no existing runner to adapt.